A founder prototyping a travel itinerary planner wants long itineraries to generate more quickly. She has been hunting for an application form, assuming that quicker output on Claude Platform needs special approval.

For three models, no such request is needed. Fast mode, the premium-priced option with up to 2.5x higher output tokens per second, comes with a default rate limit for Claude Fable 5.2, Claude Mythos 5.2 and Claude Opus 5.5. That default applies to organizations in the Start, Build and Scale usage tiers. If her organization is in one of these, she can set `speed: "fast"` on a Messages API request to `claude-opus-5-5`.

The Evaluation tier is the exception. An organization there can use fast mode with these three models once it moves to the Start, Build or Scale tier.